**In the server values for self-hosted Claude Managed Agents, is `release` the Helm release name, so `cma-server`?**

It's a version number. Set the top-level `release` to the version that you used as the image `TAG`. For a new Kubernetes install, `cma-server-values.yaml` looks like this:

```yaml
release: 1.2.3
earlierNames: false   # a new install
image:
  registry: us-docker.pkg.dev/my-project/cma
database:
  url: host=10.20.0.5 port=5432 user=cma_server dbname=cma_server sslmode=require require_auth=scram-sha-256
environments:
  - name: default
    namespace: cma
```

Use the `REGISTRY` from your build commands for `image.registry` and your own database address in `database.url`, dropping `require_auth` if passwords aren't stored as SCRAM.

Omitting `release` doesn't break the install. The chart does refuse every later `helm upgrade`, though, including one that only changes a setting.